**Rebuilding `data/` without a backup on Docker Compose**

The rebuild procedure recreates a lost `data/` directory for a Claude Enterprise MCP tunnel on Docker Compose when no current backup exists. From the deployment directory, create it:

```bash
sudo install -d -m 0700 -o 65532 -g 65532 data
```

Store the connect token again, but don't start the stack. Put the certificates back. Create both containers again, unless switching to a certificate authority (CA) that setup added already did so. If the connect token is new, have an Owner revoke the old one.